A contractor is working through an agent migration on a client's machine. Partway in, the step calls for a helper command to build the test set, and that command does not exist in this session. He wonders whether the whole process stops here.

It continues. Anthropic's single-agent-loop skill, from the single-agent-loop-kit repository, relies on commands such as `/claude-api build-eval` and `/skill-creator` where they beat its own instructions, but it includes a fallback: "If one of them is not available in the session, say so and do that part by hand from the step file."

The instruction to Claude has two parts. It first tells the person that the command is missing. It then does the work manually, following the file for the current step, such as `steps/01-baseline.md` when establishing the baseline score.